**`client.Beta.Environments.New` and `List` in the Anthropic Go SDK**

`client.Beta.Environments.New` creates an environment by sending POST /v1/environments, and it returns `*anthropic.BetaEnvironment`. Its companion `client.Beta.Environments.List` sends GET /v1/environments and returns a cursor page of environments, typed `*pagination.PageCursor[anthropic.BetaEnvironment]`. Both are beta methods of the Anthropic Go SDK. Neither takes an ID argument: each receives only a context and its own params value.

```go
client.Beta.Environments.New(ctx context.Context, params anthropic.BetaEnvironmentNewParams) (*anthropic.BetaEnvironment, error)
client.Beta.Environments.List(ctx context.Context, params anthropic.BetaEnvironmentListParams) (*pagination.PageCursor[anthropic.BetaEnvironment], error)
```